Finding the most efficient company among peers calls for Gross Margin, EBITDA Margin, free cash flow (FCF) Margin and Asset Turnover, while size metrics and absolute dollar amounts are left out. Finding an undervalued one calls instead for Market Cap, P/E and the two Enterprise Value (EV) multiples, EV/Revenue and EV/EBITDA, with growth metrics and operational details omitted. Both pairings belong to the question-driven decision framework of the comps-analysis skill, which Anthropic includes in the market-researcher plugin of its financial-services repository on GitHub.